# Model Training and Anthropic's Commercial Products

Anthropic treats its commercial products and its consumer products as separate categories when it explains how data is used for model training. Commercial products include Claude for Work, the Anthropic API and Claude Gov. Consumer products include Claude Free, Pro and Max.

**The commercial default.** By default, Anthropic does not train its models on the inputs sent to a commercial product or on the outputs that come back. A developer who calls the Anthropic API, or an employee who chats in Claude for Work, starts from this position.

**The exception.** The default gives way when a user takes an explicit step. There are two such steps:

1. The user explicitly reports feedback or a bug to Anthropic, for example by pressing the thumbs up or thumbs down button.
2. The user otherwise chooses to allow Anthropic to use their data.

In either case, Anthropic may use that user's chats and coding sessions to train its models.

**Where the default is stated to apply.** The default described here is a statement about commercial products. Claude Free, Pro and Max are handled in a separate Anthropic Privacy Center article. That separate article also covers Claude Code when it is used from a Free, Pro or Max account, so a person coding on one of those plans should consult the consumer article and not assume that the commercial default describes their account.

**Further information.** Customers who want more detail about using an Anthropic commercial offering can turn to Anthropic's Trust Center and its Commercial Terms. The same two places explain how to contact Anthropic about a privacy-related topic.